A computer science student named Tomás has an empty folder and an assignment: write a Rust program that lets Claude answer questions using tools from a separate server process. He is unsure how to lay out the project.

What he is describing is a Model Context Protocol (MCP) client, and the Rust version of the tutorial "Build an MCP client" (docs version 2026-07-28) gives the layout. With Rust and Cargo 1.88 or newer, he creates the project and enters it:

```bash
cargo new mcp-client-rust
cd mcp-client-rust
```

He then replaces the contents of `Cargo.toml`. Its package table selects the 2024 edition:

```toml
[package]
name = "mcp-client-rust"
version = "0.1.0"
edition = "2024"
```

The dependencies go in the same file. All of the client code goes in `src/main.rs`, whose generated contents Tomás replaces as he works through the tutorial.